**Q: I came across something called Windsor.ai for Organic Traffic. What is it, and how do I get it into Claude?**

Windsor.ai for Organic Traffic is a plugin listed in the Claude marketplace. Its purpose is reporting on organic search and website traffic from inside Claude, with the data coming through Windsor.ai. The listing names sources such as Google Search Console, Google Analytics 4 (GA4), Bing Webmaster Tools and SEO tools like Semrush and Ahrefs. To install it, open the plugin's marketplace page and use the "Add to Claude" button, which opens in a new tab. The package bundles a connector, six skills, five slash commands and one agent.